Rewording the system prompt has consumed a month for the developer of a furniture-store order assistant who hopes to shrink its Claude API bill. Anthropic's measurements on tau2-bench retail, all on earlier models, point to other levers. In the first automated search, the savings came from lowering effort and stepping down one model tier, while the prompt edits produced no lasting gain. Caching helped too: the cache breakpoints (markers for which prompt content to cache) produced by the Claude API skill's `cost-optimize` command reduced cost per task, and the pass rate dropped by less than identical runs differ among themselves. The developer starts there in Claude Code:

```text
/claude-api cost-optimize
```

Next comes `/claude-api hillclimb` in the evaluation's directory, to search further. The effort and model saving held its pass-rate band only narrowly, so results need confirming on the assistant's own tasks.